**Q: Claude's newest models are supposed to be good at research already. Does the prompt even matter?**

It does. Claude's latest models can find and synthesize information from multiple sources effectively, and Anthropic still recommends three practices for the best results.

Start by defining success: tell Claude what a successful answer to your question consists of, for example a comparison of three database options against criteria you name. Next, ask Claude to verify information across multiple sources. When the task is complex, add a structured approach in which Claude develops competing hypotheses, tracks its confidence in progress notes, regularly self-critiques its plan, and maintains a hypothesis tree or research notes file. That structure helps Claude get through large corpora methodically and iteratively critique what it finds.